"Learn to work agentically" is a section of AI Fluency for Scientists, a beta course on Claude Academy. It shows how to hand over a whole workflow to an AI and how to know whether the result can be trusted. Learners finish it with a tested skill that does part of their work the way they would, and an agent that reports on their field every week.